**Add key on claude.ai failed with our Google Cloud key**

*Hi all, I filled in the dialog for our Google Cloud KMS key, hit Add, and got the line below. Is claude.ai having a bad day, or is it us?*

```text
The encryption key couldn’t be added.
```

The check on your customer-managed encryption key (CMEK) failed, so look at the verification failures for your provider: AWS KMS, Google Cloud KMS, or Azure Key Vault. On Google Cloud KMS the causes are a wrong organization label, domain restricted sharing blocking the grant to Anthropic's service account, or a disabled or destroyed key version.

After fixing it, click **Add key** again. The dialog box opens with your earlier details. Select the checkbox, click **Continue**, then click **Add**.